An on-call engineer at a travel booking company, Darius, wants a pager alert if the bucket that Anthropic writes inference data to ever stops working. He notices a true-or-false health value in his Terraform state and considers wiring the alert to it.

That would give him an unreliable alarm. The value is `healthy`, a read-only boolean on the `anthropic_beta_external_storage` resource of the Anthropic Terraform provider. It appears under `status.active`, `status.available` and `status.draining`, and it says only whether the bucket passed its latest recorded check. It can stay `true` after the bucket stops working, and the provider's documentation says not to use it for monitoring.

Darius can still read `healthy` as the result of a past check, with the neighboring `last_checked_at` showing when that check ran, but his alert should not depend on it.